**Our older code sends the `fine-grained-tool-streaming-2025-05-14` beta header. I thought that was the only way to get unbuffered tool input from the Claude API. Still true?**

No. The per-tool `eager_input_streaming` field replaces that header. Fine-grained tool streaming, meaning tool input delivered as Claude generates it with no server-side buffering or JSON validation, is now enabled by setting the field to `true` on each user-defined tool that needs it in a streaming request.

The header still has an effect when sent: it turns fine-grained streaming on for any tool that leaves `eager_input_streaming` unset. To migrate, add `eager_input_streaming: true` to the tools that should keep streaming unbuffered, then drop the header. After that, tools without the field get standard buffered streaming.